**Decision guide: is Infobip Message a fit for your task?**

Infobip Message, available in the Claude Marketplace, lets you send messages through Infobip in Claude. Three questions help you compare your task with what its listing describes.

**1. Which channel do you need?**
Infobip Message names four: SMS, RCS, MMS, and Viber. If your message should go out on one of these, the channel is covered. No other channel is named on the listing.

**2. What kind of message are you sending?**
According to its listing, Infobip Message is built for straightforward notification and alerting use cases. The listing offers four examples of such messages:

- order confirmations
- delivery updates
- appointment reminders
- one-off customer notices

A task that resembles one of these falls within the purpose that the listing states. The four are given as examples of notification and alerting, so they illustrate the category and do not close it.

**3. How much do you want to manage for each channel?**
The listing describes the intended situation as one "where you want simple, reliable delivery without managing channel-specific logic." Channel-specific logic means handling that is particular to one channel, such as SMS or Viber. If you would prefer not to manage that yourself, your situation matches the one described.

**What you get**
The toolset is small. Infobip Message provides two tools, `send` and `check_status`. If your answers point to one of the four channels, a notification or alert, and no wish to manage logic for each channel, the task fits the use that the listing describes.